**Plugin variables in a hook defined in settings**

`CLAUDE_PLUGIN_ROOT`, `CLAUDE_PLUGIN_OPTION_<KEY>` and `${user_config.<key>}` are plugin variables, and a hook defined in Claude Code settings doesn't get them. When copying a plugin's hook to managed settings on a Claude Desktop SSH remote machine, replace them in the scripts and in the hook:

- `CLAUDE_PLUGIN_ROOT` becomes the path of the folder that now holds the scripts.
- `CLAUDE_PLUGIN_OPTION_<KEY>`, or `${user_config.<key>}` in the hook, becomes the option's value.

A secret option is the exception: remove each hook argument that contains it, and have the script read it from its secret file.